`claude auth login`, run interactively, signs in through `claude.ai`, `claude.com` and `platform.claude.com`. For a claude.ai account, the browser used for the sign-in also loads scripts from `assets-proxy.anthropic.com`. It loads browser checks from `hcaptcha.com`, `*.hcaptcha.com`, `captcha.claudeusercontent.com` and `challenges.cloudflare.com`. In a Claude Code self-hosted environment (public beta, Team and Enterprise plans), this is a host-side flow, so run it from a host whose egress permits it rather than widening session-container egress.